Stale memory notes and overly broad validation conditions are two kinds of leftover instruction that can stall an agent built on Claude Fable 5.2. A note such as "never retry" keeps being obeyed until someone deletes it, so it should go once it is no longer relevant. A condition such as "stop and review at the first error" can block autonomous work, so unneeded stopping conditions should be removed or narrowed. After either cleanup, the developer still confirms risky or irreversible actions through their own step.